`"updates"` and `"summarized"` are two values of `thinking.display` for Claude Fable 5.2 (`claude-fable-5-2`) in the Messages API. They differ in what comes back:

| Value | Progress updates between tool calls | Reasoning |
|---|---|---|
| `"updates"` (beta) | Returned as text | Hidden |
| `"summarized"` | Returned | Returned |

Progress updates are the narration the model writes between tool calls, and on Claude Fable 5.2 they arrive inside `thinking` blocks.